The Apache License, Version 2.0 covers contributions to the anthropics/anthropic-sdk-java repository, which holds the Anthropic SDK for Java. The repository's CONTRIBUTING.md states that by contributing, a person agrees that their contributions are licensed under it, and it points to the repository's `LICENSE` file for reference.